**My question needs facts from three different documents, and no single one has the answer. Once I have a knowledge graph, how does Claude actually use it?**

The Claude Cookbook guide to knowledge graph construction hands the graph to Claude as plain text. It picks the part of the graph relevant to the question (a subgraph), writes each edge as a subject–predicate–object triple such as `(Buzz Aldrin) --[walked on]--> (Moon)`, and puts those lines in the prompt. Claude then reasons across the triples. Because entity resolution has already merged the different names for one person into one node, edges extracted from separate documents meet there, and Claude can chain facts that never co-occur in any single document. This chaining is called multi-hop reasoning.